Pressing Ctrl+B in the interactive Claude Code terminal sends the running Bash commands and subagents that a turn is waiting on to the background. A TypeScript Agent SDK application gets the same effect, from v0.2.139 onward, by calling `backgroundTasks()` on the `Query` object, optionally with a `toolUseId`. Ending a task that is running in the background takes its ID, passed to `stopTask()`.

```typescript
// q is the Query object returned by query()
await q.backgroundTasks();

// taskId holds the ID of a running background task
await q.stopTask(taskId);
```